**One large skill or several small ones?**

Suppose Claude needs to analyze financial ratios and also follow company brand standards. Packing both into one mega-skill is the option the Claude Cookbook advises against. Its recommendation is two custom skills, each in its own clearly named folder and each covering one area of expertise, which are then combined for the larger job. Splitting the work this way avoids duplication. The Cookbook calls the per-skill rule single responsibility, and it calls the practice of combining skills skill composition.